**Why are there two user-data scopes in the Claude Compliance API? It feels like needless setup.**

The split exists so that read-only audit keys cannot delete content. Reads of user content accept `read:compliance_user_data` or the read-only audit scope `read:org_audit`. A `DELETE` on chats, files, projects or code artifacts requires `delete:compliance_user_data`. A Compliance Access Key without that scope gets a 403 `permission_error`:

```text
Missing required scopes. Got: ['read:compliance_user_data'] Needed: ['delete:compliance_user_data']
```

`Got:` lists the key's scopes and `Needed:` names the scope that the delete endpoint requires. You cannot add it afterwards, because a Compliance Access Key's scopes are fixed at creation. Create a new key with `delete:compliance_user_data` selected.